**My Claude Max plan comes with monthly API credits. Where do I see them, and will API usage end up on my subscription bill?**

Look in the Claude Console. Monthly API credits for Claude Max, Ultra, and Team plans appear on the Billing page of the Console organization linked to your account. All of your credits are listed there, each with its amount and expiry date, so that page shows how much you have and when it expires. As for the bill, that API usage is never charged to your Claude plan.